Badger Maps (Standard), the Claude marketplace listing for the Badger Maps field sales platform, names 21 tools. Grouped by their names, they cover five kinds of item: accounts (10 tools, such as `search_accounts`), routes (4 tools, such as `create_route`), check-ins (3 tools, such as `create_checkin`), follow-ups (2 tools, such as `list_overdue_followups`) and users (2 tools, such as `find_user`).